Kwame analyses service coverage for a mobile bike-repair business whose vans include electric ones. His questions concern routes, how far a van can get and road conditions, and his manager wants the results shown visually.

The TomTom Maps MCP Server, listed in the Claude marketplace as the TomTom Maps plugin, has tools in both groups. For routing and traffic, it includes `tomtom-routing`, `tomtom-reachable-range`, `tomtom-ev-routing` and `tomtom-traffic`, where EV abbreviates electric vehicle. For maps and visualization, its two tools are `tomtom-dynamic-map` and `tomtom-data-viz`. These six tools line up with services that the marketplace listing says the server gives access to: routing, traffic and dynamic map rendering from TomTom. All six come in the same plugin, which Kwame can get by following the "Add to Claude" link on its marketplace page.